Xiangru Chen, VP of Engineering at Cresta, commented on building with Anthropic in an October 5, 2026 article about Conductor, Cresta's agent builder on the Claude Agent SDK. "Anthropic gives us a strong, general-purpose foundation for agentic software development," Chen said. "That lets us put our engineering investment where Cresta creates the most durable customer value."